**Python activation and login prompts in Claude Code for VS Code**

By default, the Claude Code extension for VS Code activates your workspace's Python environment as it runs Claude, provided the Python extension is present. The switch behind this is `claudeCode.usePythonEnvironment`, which is `true` unless you change it. In a third-party provider setup, you may want the extension to skip its authentication prompts. That is off out of the box, and you enable it by changing `claudeCode.disableLoginPrompt` from `false` to `true`.

```json
"claudeCode.disableLoginPrompt": true
```